The citations feature of the Claude API, which returns the exact document passages behind Claude's claims, is eligible for zero data retention, abbreviated ZDR. That eligibility comes with one qualification: restrictions apply to the group of models that Anthropic designates as Covered Models. The model in use therefore matters when working out how ZDR applies to a request that uses citations.